"Immutable per version" describes the agent object in Claude Managed Agents. An agent is the reusable object that holds a model, a system prompt and tools, and each of its versions stays as it was created. An update that changes the agent produces a new version instead of altering the existing one. In the Ruby SDK, such an update goes through `client.beta.agents.update`, and an agent's version number is read from its `version` field.